**Q: A contractor who attested to several controls has had her account deleted. What remains of those attestations, and is her identity recorded anywhere?**

The Security posture attestations remain, minus her account. After the attesting person's account is deleted, Anthropic keeps the fields (the control, the value, the time of attesting, any end date) without that account. The comments, meaning the written answers she saved with the attestations, are kept too. Her identity may still be recorded in one other place: the Activity Feed can hold a separate record of who attested, and deleting the account does not delete it. That feed record never includes the comment.